**Deleted the advisor line from my config file, redeployed, still seeing consultations**

*I treat my config as the full desired state. My Claude Managed Agents (beta) agent has the `multiagent_20261001` type, so I assumed that a key missing from the update gets cleared.*

That assumption doesn't hold for `advisor`. On an agent of the `multiagent_20261001` type, an update that never mentions `advisor` keeps whatever advisor is configured, so the primary thread can still consult that model mid-turn. Put the key back in your file with an explicit disabled value:

```python
multiagent = {
    "type": "multiagent_20261001",
    "advisor": {"type": "disabled"},
}
```

Send this only to agents that already have that type. On an older `coordinator` agent, it changes the type, drops the `agents` list, and leaves `subagents` and `workflows` at their defaults, which are on.